# Decision guide: which `reuse` form for a Claude Approvals rule?

In Claude Approvals, the `reuse` key on a rule in `.claude/approvals.yml` selects what still counts after a push changes a pull request's diff. Choose by what you want to keep.

**Only people's approvals.** Write `seats: <condition>` under `reuse`.

**One classifier's earlier answer.** Write `<classifier>: <condition>` under `reuse`, using that classifier's name as the key.

**Both at once.** Give the condition directly, as `reuse: <condition>`. It can keep people's approvals along with earlier answers from any classifier that the rule reads or lists under `advisory`, the key that runs classifiers without making the rule depend on them.

**As little as possible.** Write `reuse: false`. Once a push changes one of the rule's files, nothing is kept apart from the exceptions below.

**No value while an override applies.** Write `reuse: unset` in the override to remove the rule's value.

## Limits of `false` and of omitting the key

Neither choice clears everything. Things that can still count include:

* Earlier approvals and answers, when no rule matches any of the files that the push changed
* An approval, a Code Review pass, or an answer from a `repo/` or `org/` classifier, when the diff goes back to the version it was given on

## Side effects of adding the key

As soon as a policy file has a `reuse` key, a person's approval can outlast a push that changes only files where the approval couldn't count, such as files whose rules name only other approvers.

A form that keeps approvals also opens a path around review: the author gets an approval, edits a protected file, and merges without a human seeing that edit. Add a rule for the file so that the earlier approval stops counting.